**Q: Got a sample MCP `ModelPreferences` with a preferred model, a fallback and priorities together?**

This object, valid for `sampling/createMessage` in Model Context Protocol (MCP) version 2026-07-28, combines them:

```json
{
  "hints": [
    {"name": "claude-3-sonnet"},
    {"name": "claude"}
  ],
  "costPriority": 0.3,
  "speedPriority": 0.8,
  "intelligencePriority": 0.5
}
```

Hints are evaluated in order with the first match taken, so `claude-3-sonnet` is tried first and `claude`, which should match any Claude model, acts as the fallback. The priorities run from 0 (not important) to 1 (most important). Here speed ranks highest at 0.8, intelligence follows at 0.5, and cost comes last at 0.3. The client MAY ignore these preferences. `ModelPreferences` is deprecated as of protocol version 2026-07-28 (SEP-2577) and remains in the specification for at least twelve months.